**When Claude's answers miss what you had in mind**

A request that leaves everything open hands the decisions to Claude's own interpretation. To steer the response toward a particular result, write out what you want as clear guidelines or as steps to follow. Claude Academy's course on Claude with Amazon Bedrock calls this practice being specific, and presents it as one of the most effective methods for getting better output from Claude.